An accounting app scans A4 invoices at 130 DPI, producing 1075×1520 px images, and sends them to a standard-resolution-tier Claude model to locate totals. The developer skipped any conversion because both sides are under 1,568 px. Yet the boxes consistently miss the totals.

Staying under the edge limit does not guarantee that an image keeps its size. Claude also enforces a visual token limit, with cost calculated as `⌈width / 28⌉ × ⌈height / 28⌉`. This scan costs `39 × 55 = 2145` tokens, above the standard tier's budget of 1,568, so Claude resizes it to 924×1307. Overlooking this token-triggered resize is the most common cause of misaligned coordinates.

She can resize each scan to 924×1307 before sending it through the Claude API. Alternatively she can rescale the results in her own Python code:

```python
original_x = x * 1075 / 924
original_y = y * 1520 / 1307
```